**Interrupt first or repair first?**

*A Managed Agents session in my self-hosted environment went `idle` with `requires_action` moments after a worker claimed it. No error event, but the worker log shows a memory store mount error. In what order do I recover?*

Repair the worker host first, then send `user.interrupt` to the session. The interrupt re-queues the work, and the next claim retries the mount, so the cause needs to be gone by then. The repair depends on the log line: remove a leftover store directory (its unsynced edits are lost), make `/mnt/memory` writable for the worker user, or forward `ANTHROPIC_WORK_SECRET` into the sandbox. After the fix, the `user.interrupt` event gets the work moving again.